# Ruby and PHP side by side: a ticket-triage agent

Two teams build the same agent on `claude-haiku-5-5`: it collects ticket notes, calls tools and returns a typed verdict. Both use the SDK helper for message threads, the Claude Messages API beta (header `message-threads-2026-08-12`) that avoids re-uploading the conversation on each turn.

**Typed verdicts.** Both teams declare the format while creating the helper, since it can't change afterward. Ruby passes `output_config: {format: MyModel}` to `thread(...)` and reads `reply.parsed_output`. In PHP, naming a model class in `outputConfig` makes `send()` set `parsed` on the text blocks. A Go port would point `Params.OutputConfig.Format.Schema` at a struct, and `Send` would unmarshal into it.

**Collecting notes.** Notes arrive before the agent is ready to ask anything. Ruby's `thread.append(...)` and PHP's `$thread->append(...)` add them with no API request; the C# and Go name is `thread.Append(...)`.

**Running tools.** To let the SDK's beta tool runner work on the thread that already holds the ticket, create the runner from that thread:

```ruby
runner = thread.tool_runner
```

```php
$runner = $thread->toolRunner();
```

Python uses `thread.tool_runner()`, and TypeScript and Java use `thread.toolRunner()`. C# and Go take the tools as an argument: `thread.ToolRunner(tools)` and `thread.NewToolRunner(tools)`.

**Escalating with a new system prompt.** Here the two SDKs diverge. Each can take the params (`thread.params` in Ruby, `$thread->params()` in PHP), which contain the fields and the full conversation, change `system`, and create a new helper from them. On a model with preserved thinking, the thinking blocks must be left out. Only Ruby's params include the request options, so the PHP team passes those a second time.